**I assumed that once Claude Code recognizes an rm as hitting a critical path, the sandbox can never wave it through. True?**

There's an exception. A critical path is a directory Claude Code protects from `rm` and `rmdir`, such as your home directory. The sandbox's auto-allow mode can approve some of the removals that the check recognizes inside inline scripts, and it does so without prompting you. An inline script is one passed to `sh`, `bash`, `zsh` or a similar POSIX shell with `-c`, like this:

```bash
bash -c 'rm -rf ~'
```

The exception applies outside plan mode. From Claude Code v2.1.345, auto mode is excluded from it as well, so on those versions it holds only outside both plan mode and auto mode.